An insurance-claims triage service audits its agent by counting tool events. One afternoon the agent reports a failed policy lookup, yet the event history holds nothing for it, and the team suspects lost data.

Nothing was lost. In Claude Managed Agents sessions with async tools (beta, header `managed-agents-2026-04-01`), the agent works through scripts, and calls are a script's only route to files, the network, and credentials. A tool call that the agent makes outside a script never runs and produces no event; the agent just receives an error. Calling a tool the session lacks, a removed one for example, ends the same way whether the agent or a script makes the call.

The audit needs one exception: when the tool belongs to an MCP server that the API couldn't use, the call still fails, but events can exist for it.